**Proving that clearing a manifest leaves storage intact**

The proof is a diff containing the removed manifest and nothing else. To get it, a tester records sorted `find` and `stat` output for both the `WebsiteData` storage tree and the `wef` manifest tree under the real `$HOME`, runs the script, records the output again and compares. With `snap` as the function that makes the recording:

```bash
snap > before.txt;  <run the script>;  snap > after.txt;  diff before.txt after.txt
```

Afterwards, any planted files are restored and the diff is repeated to confirm the machine was left as it was found. Anthropic's claude-for-msft-365-install plugin specifies this check in its `verify` skill.